**Q: Am I right that one of the things Carvana valued in Claude Tag was not having to build its own data access protections?**

Yes. Alex Devkar, Carvana's SVP of Engineering and Analytics, put it this way in Anthropic's case study: "Claude Tag gives us the flexibility to provide teams with access to the data they need while maintaining appropriate controls. Previously, we would have had to build and maintain those protections ourselves." Claude Tag, the AI agent that Carvana uses in Slack, can run under its own scoped identities. Carvana set up one connection to its cloud data warehouse, plus separate identities that give individual teams their own slice. With Carvana's earlier homegrown Slack bots, connecting more services while preserving team-specific permissions would have required significant additional work.